SearchResult is the object type in the `results` array returned by Glean's `/rest/api/v1/search` endpoint. It has five fields: a per-result `trackingToken` to keep for feedback, the document's `title`, a `url` that is a permalink to the document in its source system, `snippets`, and `document`. Snippets are match-centered previews with this shape:

```json
{"text": "...", "snippet": "..."}
```

The enterprise-search skill's API reference says to prefer `text`, since `snippet` is deprecated and may contain highlight markers.